`.googleCredentials()` in Java passes a Google credentials object to the SDK client for Claude Models on Google Cloud (Anthropic managed) when the client is created. The same option is `credentials` in Python, `googleAuth` in TypeScript, `googleCredentials` in PHP, `google_credentials` in Ruby, `GoogleCloudClientOptions.GoogleCredential` in C#, and `.auth(credentials)` in Rust. It ranks second in credential precedence, so it applies only when no token provider is passed. The Go SDK doesn't include it.